The Claude Code status line is a bar at the bottom of the interface that shows the output of a shell script you configure. It is not visible at every moment: it temporarily hides during certain UI interactions. The help menu is one such interaction and permission prompts are another, and these two are examples rather than a complete list.